**Q: I was going to add idempotency keys only to requests that get retried. Is that enough under the Zoom plugin's high-volume meeting pattern?**

It isn't. The rule in the Zoom plugin's High-Volume Meeting Platform use case reads, "Require idempotency keys on all meeting-creation requests." That covers first attempts as well as retries. The architecture includes an Idempotency Store that the Command Service uses.

A companion rule, the first in the list, is to keep the command and event planes separate. Commands such as meeting creation run from the API Gateway through the Command Service, while events arrive through webhook ingress and end in the Meeting State Store. The Zoom plugin is a partner-built Claude plugin in Anthropic's knowledge-work-plugins GitHub repository.